**Five assumptions to drop about Google Cloud KMS keys for Claude CMEK**

With customer-managed encryption keys (CMEK), an organization supplies Claude with its own Google Cloud KMS key. These beliefs come up often during planning, and each one is mistaken.

**"Once the key is in use, everything in the workspace moves under it."** On Claude Platform, data that already exists in a workspace stays under Anthropic's key. A new workspace is therefore the ideal choice, and whichever workspace is used must be one that retains data.

**"The key has to live in one particular region."** Any Cloud KMS location is accepted. Latency is the reason to prefer some over others, and it is lowest in `us-east5` and `us-central1`. A key ring the team already has can be reused.

**"gcloud gives HSM protection automatically."** `gcloud kms keys create` produces a software-protected key when `--protection-level=hsm` is left out. Anthropic strongly recommends HSM protection, so include the flag, or select HSM as the Protection level in the Google Cloud console.

**"Only a brand-new key qualifies."** An existing key can serve, provided the organization label is added to it first. That label is `anthropic-org-<ORGANIZATION_UUID>` set to `true`, where the placeholder is the Anthropic organization ID in lowercase. A new key receives it at creation, through `--labels=anthropic-org-<ORGANIZATION_UUID>=true` in gcloud or through **Additional settings** and then **Add label** in the console.

**"Google Cloud logs every use of the key already."** Anthropic's use of the key appears in Cloud Logging only after Cloud KMS Data Access audit logs are enabled, and they start out off. Turn on Data Read and Data Write before beginning the setup.